Every non-archived thread in a Claude Managed Agents (beta) session, including the primary, gets interrupted when the interrupt event names no thread. To halt a single session thread, put that thread's ID in the event. The event type is `user.interrupt`, and the field that carries the ID is `session_thread_id`, shown here in Python:

```python
event = {"type": "user.interrupt", "session_thread_id": thread.id}
client.beta.sessions.events.send(session.id, events=[event])
```